Curators at a regional museum dictate notes about each artifact, and a cataloging tool on Claude Opus 5 turns them into records with fixed fields. The museum's organization runs with customer-managed encryption keys (CMEK), and the developer now wants Claude Fable 5.2 behind the tool.

Those fixed fields come from structured outputs, which the requests turn on with `strict: true` on tools and with `output_config.format`. Support depends on the model in a CMEK organization: Claude Opus 5 has structured outputs there, and Claude Fable 5.2 doesn't.

Each request that moves to `claude-fable-5-2` therefore needs both settings deleted. The checking moves into the museum's own code, which should validate what Claude Fable 5.2 returns, confirming for example that a record has its date and material fields, before writing it to the catalog.